**Q: The Zoom plugin's web Video SDK skill links to a whole pile of files. If I only have time for a few, which ones matter most?**

The video-sdk/web skill in the Zoom plugin, part of Anthropic's knowledge-work-plugins repository, singles out three "most critical documents" for the Zoom Video SDK for Web:

1. **SDK Architecture Pattern** (`concepts/sdk-architecture-pattern.md`), the master document, which gives the universal 5-step pattern.
2. **Common Issues** (`troubleshooting/common-issues.md`), covering `getMediaStream()` returning undefined, video not displaying and the deprecated `renderVideo()`.
3. **Singleton Hierarchy** (`concepts/singleton-hierarchy.md`), a 4-level navigation map showing how to reach every feature.

The skill recommends reading the SDK Architecture Pattern first.